A session that only meant to swap models can end up with a different effort level and a different serving geography in Claude Managed Agents (beta). Both settings belong to the agent's `model` object, and a per-session override discards that object in full. Effort reverts to the model's default, and requests follow the workspace's `default_inference_geo` rather than the agent's pin. Preventing this means repeating `effort` and `inference_geo` inside the `model` value of the `agent_with_overrides` object.